**Keeping a cached document through a twenty-minute pause**

Readers of a research tool often stop for twenty minutes between questions about the same report. That gap is longer than the 5 minutes for which a Claude API prompt cache entry is kept by default, but shorter than an hour. To keep the entry for 1 hour, the tool's Python code sets an explicit TTL (time-to-live) on the content block that holds the report, changing its marker to `"cache_control": {"type": "ephemeral", "ttl": "1h"}`. With the report stored in `report_text`:

```python
system = [{
    "type": "text",
    "text": report_text,
    "cache_control": {"type": "ephemeral", "ttl": "1h"}
}]
```